Home inspectors dictate notes, and Claude turns them into full reports, but reports on large houses sometimes break off before the roof is covered. Those responses from the Claude Messages API carry `stop_reason` `max_tokens`, meaning the output limit was reached.

The Python app can finish the report by asking again with three messages: the original prompt, the text collected so far as an `assistant` message, and a closing `user` request to carry on.

```python
messages = [
    {"role": "user", "content": prompt},
    {"role": "assistant", "content": full_response},
    {"role": "user", "content": "Please continue from where you left off."},
]
```

Each new reply's text is added to `full_response`. The app repeats this a bounded number of times, for example 3 attempts with `max_tokens=4096` each, and stops once `stop_reason` is no longer `max_tokens`.

Requests that enable Resumable Messages (beta) can lose text this way and should resume the turn instead.